**Q: Total beginner here. I've installed `@anthropic-ai/google-cloud-sdk`, but I don't know what a first request to Claude looks like in TypeScript. Can someone show me?**

Import the `AnthropicGoogleCloud` client, construct it with your GCP project id and workspace id, and call `client.messages.create`:

```ts
import { AnthropicGoogleCloud } from '@anthropic-ai/google-cloud-sdk';

const client = new AnthropicGoogleCloud({
  project: 'my-gcp-project',
  workspaceId: 'wrkspc_...',
});

const message = await client.messages.create({
  model: 'claude-haiku-5-5',
  max_tokens: 1024,
  messages: [{ role: 'user', content: 'Hello, Claude!' }],
});

console.log(message.content);
```

Replace the two placeholder values with your own. This sends "Hello, Claude!" to `claude-haiku-5-5` on Claude Models on Google Cloud (Anthropic managed), and the reply arrives in `message.content`. No auth options are passed here, so the client gets its Google bearer token from Application Default Credentials.